Someone who wants to alter how the Model Context Protocol (MCP) initialization handshake works, or who has a change to the transport layer in mind, will not find a home for that proposal in the effort that defines Server Cards. Handshake and transport changes are both explicit exclusions in the charter of the MCP Server Card Working Group.